**`/ide` and the Claude Code IDE extension**

`/ide`, run from a terminal outside the IDE, is one of two ways to install or update the Claude Code IDE extension after a change in version 2.1.318 (November 4, 2026). The other way is the editor's own extensions view.

```
/ide
```

That release stopped Claude Code from installing or updating the extension when Claude Code was started in an IDE terminal, so launching it there no longer did the job.